**Q: Is there anything hands-on in the Claude Academy lesson about designing AI assignments, and how much time should I block out?**

There is an exercise called "Assignment Architecture" in the lesson "Designing assignments for AI Fluency," part of the Teaching AI Fluency course. Its estimated time is 10 minutes. The goal is to create a comprehensive assignment that both develops and assesses AI Fluency. You don't start from a blank chat: the exercise continues your earlier conversation with an AI about assessment design, the one from Exercise 1, and it refers back to the rubric you created. It has two parts, connecting to your rubric and selecting assignment components.